For weeks, a museum audio-guide planner has run on Claude Managed Agents without keeping any long-term notes. Its developer now has dozens of past sessions full of useful detail about exhibits and tour pacing, and would like to distill them into something the agent can consult. There is no existing set of notes to start from.

A dream can still do the job. Dreams are in research preview on the Claude API, and each takes a pre-existing memory store along with 1 to 100 sessions whose transcripts Claude mines for insights. When only transcripts exist, the fix is to create an empty memory store first, then pass it as the `memory_store` input:

```python
{"type": "memory_store", "memory_store_id": store_id}
```

In this Python entry for the dream's `inputs` list, `store_id` holds the empty store's ID. The results go to a separate output store.